`review.mode` in `agentpolicy.yaml` decides what happens to a proposed network rule that proves inside the ceiling in the openshell-policy quickstart (anthropics/claude-quickstarts, NVIDIA OpenShell). It matters only where proposals are on. `manual` records "recommend approve" and leaves it for a person (`openshell rule approve`). `auto-within-ceiling`, the demo's mode, approves it if OpenShell's own risk check also reports no findings. `claude`, which is experimental, sends it to the reviewer agent, which may approve, reject with guidance, or escalate.